Tomasz, a release engineer, saved an executable script on his test machine that should record what Claude says at the end of each turn. Nothing ever calls it, because he has not told Claude Code when to run it.

In a Claude Code self-hosted environment (public beta, Team and Enterprise plans), the script has to be registered as a Stop hook, which runs when Claude finishes a turn. Tomasz merges this block into `~/.claude/settings.json` on the runner host:

```json
{
  "hooks": {
    "Stop": [
      {
        "hooks": [
          {
            "type": "command",
            "timeout": 10,
            "command": "\"$CLAUDE_CONFIG_DIR/hooks/e2e-stop-hook-capture.sh\""
          }
        ]
      }
    ]
  }
}
```

The hook has type `command`, a `timeout` of 10, and a path built from `$CLAUDE_CONFIG_DIR`. The script itself lives at `~/.claude/hooks/e2e-stop-hook-capture.sh`. If the runner is already running, it needs a restart to pick up the block, which belongs on test runners only.